Structured outputs with a raw JSON schema, meaning a schema sent as plain JSON that Claude's response follows, have stable status on these platforms: the Claude API, Amazon Bedrock, Amazon Bedrock (bedrock-runtime), Claude Platform on AWS, Claude Models on Google Cloud (Anthropic managed), Claude Models on Google Cloud (Google managed), and Microsoft Foundry.